A lead developer at a small furniture retailer notices that her team repeats the same cycle with every outside service it connects to. They write the code, ship it, and then spend the next weeks patching error handling after customers hit failures.

Anthropic's article "How to integrate APIs seamlessly," dated October 27, 2025 and filed under the Claude Code product, addressed this pattern. It argued that teams should shift from reactive debugging to systematic integration planning. In practice, that means dealing with authentication, rate limits and edge cases before they break production, and building resilient API integrations from the start. The article granted that traditional approaches work, but said they need extensive trial-and-error cycles to discover failure modes that a team could have anticipated upfront. For her team, the change is to move that discovery into the planning stage.